`change_rationale` and `diffs` are the two optional `Variant` fields that explain a version's edits in a hillclimb eval report (schema hillclimb/v2, file `state.json`). The first is markdown, rendered above the diffs. The second holds two arrays: `incremental` compares vN with vN-1 and comes from `change.patch`, while `cumulative` compares vN with the baseline and is recomputed from snapshots.

```ts
change_rationale?: string,
diffs?: {
  incremental: [{ rel_path: string, unified_diff: string }],
  cumulative:  [{ rel_path: string, unified_diff: string }],
}
```